A person with about 15 minutes, no files to upload and no external tools can still practice turning an idea for a goal system into a functioning app. The exercise consists of telling Claude what the tool should do and watching Claude build it as something interactive. Claude Academy offers this personal-use walkthrough under the title "Build a custom bucket list", with a browsable collection of life experiences as its worked example.